Solidity Storage Optimizer is part of Solidity Workbench, a plugin in the Claude marketplace that gives coding agents Solidity skills. According to the plugin's listing, it reduces what a contract pays for storage, and it does so in two ways. Each record takes up fewer slots, the 256-bit units in which the contract's storage is held, and slots that have been freed are used again.